Wildfire danger and wind conditions for as many as 6 locations can be displayed together in a Claude conversation through a plugin powered by Tomorrow.io. The danger measure used is the Fire Weather Index. The widget presenting these readings has a similar but different name, Fire Risk Index, and it comes with the Tomorrow.io Weather MCP App from the Claude marketplace.